**My worry with AI-written sales email is that it won't sound like me. How does Apollo deal with that?**

Apollo, the sales engagement platform, has a Claude-powered component called voice and tone matching. According to Anthropic's customer story about Apollo, Claude analyzes samples of a salesperson's past successful emails to learn that person's writing style. It then adapts generated content to match the salesperson's voice and preferred tone. The samples are the user's own earlier emails, so the style being matched is specific to each salesperson. Claude 3.5 Haiku was the model that generated Apollo's AI-driven outbound messages.